**`filter` in `read_page` (`BetaBrowserReadPageFilter`)**

`filter` is an optional parameter of `read_page`, the browser toolset tool that returns a page's accessibility tree in the Claude Platform's beta Messages API. Its type, `BetaBrowserReadPageFilter`, accepts `"all"` or `"interactive"`. When `filter` is omitted, the tree includes every visible element. The value `"interactive"` includes interactive elements only, and `"all"` additionally includes off-viewport elements.

```json
{ "filter": "interactive" }
```